**Q: Square roots with the example calculator in the Claude Cookbook tool evaluation recipe. How?**

Raise the value to the power 0.5. The example calculator tool in the "Tool evaluation" recipe (September 2025) returns an error on `sqrt`, so that function is not an option. In the sample report (the recipe's Python agent loop sets the model to `claude-sonnet-4-6`), the agent solving 3x² - 7x + 2 = 0 tried `sqrt` first, got an error, and ended up writing the quadratic formula with `**0.5`:

```python
(-(-7) + ((-7)**2 - 4*3*2)**0.5)/(2*3)
```

The tool returned 2.0, the larger root, and the answer `2` was marked correct. The exponent has to be written with `**`, because `^` also causes an error in this tool.